Grace has two small children and exactly 40 hours to prepare for her Evidence final. She needs to know how to divide them.

A study emphasis recommendation in the exam-forecast skill, part of the law-student plugin in Anthropic's claude-for-legal repository, sorts topics into three tiers. It rests on both past exam patterns and current syllabus coverage. Heavy topics are those likely to anchor the exam and get 40-50% of study time. Moderate topics are supporting ones and get 30-40%. Sanity check topics were covered in class but are historically under-represented on exams, and they get 10-20%, just in case.

Applied to Grace's 40 hours, that comes to 16-20 hours for Heavy, 12-16 for Moderate and 4-8 for Sanity check. The skill frames these shares as a weighting heuristic for study time, not a prediction of the exam.